How much of an Astravue workspace can Claude see, and what can it change? Claude's view matches the user's view and goes no further, because each request uses that person's own Astravue permissions. Write actions are explicit and limited in scope to the work items the user names. Both claims come from the Claude marketplace listing for the Astravue App.